The number of delegate calls in a single turn is bounded in the reference commerce agents of anthropics/commerce-agents. A delegate is a second model call, written as a `DelegateExtension`, that receives a brief and returns one validated result. The per-turn bound is named `max_delegate_calls_per_turn`, and the code that applies it is `_run_delegate`, found in `commerce_common/execution.py`.